A science journalist is looking for a case in which an AI tool went beyond the best previous calculation in theoretical physics. Her editor will accept it only if a qualified person checked the answer.

Claude Science, Anthropic's product for scientific research, has a reported result that fits. According to Anthropic's announcement of December 15, 2026, Claude Science computed a nine-loop scattering amplitude from a simple prompt, which was one loop past the previous record. On the editor's question, Anthropic says that a physicist who helped set that previous record verified the result. The journalist can report the nine loops, the simple prompt and the verification, attributing all three to Anthropic's announcement.